# How to map a new system with `custom-connector`

In the claude-for-manufacturing plugin (anthropics/claude-plugins-official), the `custom-connector` skill brings a new system in by mapping it onto the schema defined in version 6 of the consolidated dataset contract. That schema describes the joined working file, one tab per entity, that data-dependent skills read.

1. **Fill the common columns on every row.** These are the columns found on every entity tab, and they include `source_system` (which system the row came from) and `source_ref` (file and row, or connector record ID).
2. **Map each key to its pair.** Join keys come in two columns, such as `part_number` and `part_number_verbatim`. The new system's own identifier goes in the verbatim column, and the normalized form comes from the ladder, the documented sequence of key normalizations.
3. **Leave out fields that have no home.** Either the schema gains the field through a version bump, or the field stays out.
4. **Pair numbers with units.** Every `qty` needs a `uom`, which is never inferred. Every `amount` (standard cost, PO cost or sales price) needs a `currency` as an ISO 4217 code. Under rule 5, differing units of measure are flagged instead of being silently summed.
5. **Account for signs.** Quantities on `sales_orders` and fulfilment rows are positive. Lines that a system signs negative are read as absolute values and flagged `sign_convention`, and `qty_verbatim` holds the number as it was signed.

The first three steps are the contract's requirements for mapping, and the last two come from its quantity rules.

## What stops a total downstream

Most data gaps only degrade a consuming skill's output, but two block it. A `join_status` of `duplicate` blocks any total including that key, and both rows are surfaced. The `integrity_flags` value `mixed_sign` blocks any total of that record type's quantities.